**Claude for Teachers, district org. Can we force logins through our identity provider and create accounts automatically?**

Yes to both. Admins of a school or district Claude for Teachers organization can require district single sign-on (SSO) and provision members through SCIM, and both controls are in Organization settings. During setup, you connect your identity provider, turn on Require SSO, and then turn on automatic account creation, using either SCIM or just-in-time (JIT) provisioning. One side effect to plan for: once automatic account creation is on, email invitations are disabled. Teachers who join later sign in with SSO and land directly in your organization. The Help Center article "Set up JIT or SCIM provisioning" has the details.